**Agent Proxy key and runner versions**

An Agent Proxy key is issued for a self-hosted environment that uses the self-hosted Agent Proxy (public beta). Once the environment has the key, its sessions on an outdated Claude Code can fail, and that includes sessions on runners that don't use the proxy at all. The order of steps matters: update all of the environment's runners first, and issue the key afterward.